**Q: Answers that cite a clause an amendment already replaced are my main worry. In the Claude for Healthcare contracts skill, is that fixed by using a stronger model?**

According to the skill's README, no: amendment-chain resolution is a matter of architecture, not model. Grouping an amendment family (a base contract and its amendments) into one extraction call lifted the chain-resolution rate of every tested model, listed as opus, fable, sonnet and haiku, to about 87–93%, with a stale-term trap rate of 0–8%. Reading each document separately resolved only 53–64% of chains, and it asserted a displaced base term in 80–98% of the families that had one. The README states that both sets of figures were measured.